**`--force` and outside edits in `ant apply`**

`--force` lets `ant apply` (`ant` CLI 1.30.0 or later) proceed when a managed Claude API resource was edited, archived, or deleted outside its files, for example in the Claude Console. The flag overwrites the edit or creates a replacement.

```bash
ant apply --force
```

Without it, the plan ends with `This plan cannot be applied:` followed by the reason, and the command exits with `refusing to apply`.